How far does one step move the page? Helena asks this while building a tool that walks through long archive pages for a local newspaper. She had assumed the distance was given in pixels and tried a value of 800.

That value is out of range. In the beta Messages API of the Claude platform, the browser toolset's `scroll` action has an optional field named `scroll_amount`, and its unit is scroll-wheel notches. The minimum is 1 and the maximum is 10. When the field is omitted, the default is 3 notches.

For the largest single move down an archive page, the input sets the field to 10:

```json
{
  "scroll_direction": "down",
  "target": {"type": "coordinate", "x": 400, "y": 500},
  "scroll_amount": 10
}
```

Pixels do appear in this input, but only in the `x` and `y` of the `target`, which say where in the viewport the scrolling happens.